Does restricting a Claude Platform organization to certain IP ranges also restrict what a running agent connects to? It doesn't. Networking inside the Claude Managed Agents runtime is left alone, as are the agents. What gets checked is the origin of calls to the Memory stores, Vaults, Environments, Sessions, and Agents endpoints, made with either a Workload Identity Federation token or an API key. This is the scope of the beta IP allowlist for Claude Managed Agents.